To decide well on its next action, a coding agent can draw on the full history of a developer's session. Anthropic's customer case study credits Claude's extensive context window with giving that awareness to Cascade, the AI agent made by Windsurf, without specifying a model version. The ability to understand and reason about long sequences of development activity was, by the study's account, the specific reason that Windsurf chose Claude.